Each feature in a claude-for-manufacturing geometry estimate is read from one drawing revision, and the estimate's header names that revision. Two paths have no drawing to point to. On path C1 the features trace to the STEP file through their `source_ref`, and on path A, built from text, the estimate is good for a ROM (rough order of magnitude) only. Those are the only cases in which the field may be null; its name is `drawing_revision_priced_to`.